An unrequested music bed beneath the spoken lines is a failure mode that the QuickDesign skill (quickdesign plugin, anthropics/claude-plugins-community) traces to quoted speech in the prompt. Writing `No music score.` removes it. Listing which background sounds to preserve is discouraged, because the skill says over-prescribed audio ends up feeling scripted. The model with this default behavior is Seedance 2.0 Reference-to-Video, slug `seedance-2.0-r2v`.